**Questions and answers: explaining a member's experience with Compliance API settings**

When a member reports that something was held, refused or unavailable, the Compliance API's effective settings response (`GET /v1/compliance/organizations/{organization_id}/settings`) can often show which organization setting is involved. Limits from a member's role are not reflected in it.

*Why is a published skill not yet available to the organization?*
Check `claude_ai_skill_publish_policy`, an entry of type `skill_publish_policy` that matches the admin setting "Publishing". It covers both skills and plugins. Under `review`, the item waits for an administrator's approval. Under `off`, publishing is refused, and under `open`, the item is published without review.

*The policy is `open`, so why can one member still not publish?*
A member's role can limit publishing further than the organization-wide policy does.

*Why can a member not ask an admin to enable a connector?*
Look for `enable_connector` in `disabled_admin_request_types`. That string list names the kinds of request members cannot send to their admins.

*Which groups may contact Anthropic's support team?*
`support_contact_designated_groups` lists them by group ID. Members of those groups can contact support, and the related admin setting is "Message the Anthropic team".

*Where does the extra text in a denied request's error come from?*
It can come from Inference hooks, the feature that asks the organization's endpoint for verdicts on prompts. In the `inference_hooks_configuration` value, `deny_message_enabled` reports whether the blocked prompt message is turned on. When it is on, the error for a denied request gets the administrator's message added to it. If the administrator configured no message, a default is added instead. The response reports only the on or off state and never contains the message itself.